# Worked example: Claude Sonnet 5 at medium effort, with both models capped at high

An administrator of Claude Desktop on third-party (3P) wants the picker to offer Claude Sonnet 5 and Claude Opus 5. New work should begin on Claude Sonnet 5 at medium effort, and neither model should go above high effort. This configuration does all of that:

```json
{
  "inferenceModels": [
    { "name": "claude-sonnet-5", "maxEffort": "high" },
    { "name": "claude-opus-5", "maxEffort": "high" }
  ],
  "defaultModelEffort": "medium",
  "alwaysStartWithDefaultModel": true
}
```

**Which models appear.** `inferenceModels` lists what the picker offers, and its first entry is the default model. Placing `claude-sonnet-5` first is what makes Claude Sonnet 5 the default. Each ID must be the exact one that the provider expects: `claude-sonnet-5` is the form on Google Cloud's Agent Platform, while Amazon Bedrock uses IDs such as `us.anthropic.claude-sonnet-5`.

**How high effort can go.** The cap belongs to each model, so `maxEffort` sits inside the model's object entry next to `name`. Both entries here carry `"maxEffort": "high"`.

**Where effort starts.** `defaultModelEffort` is a top-level key, outside the list. It gives the default model its starting level, which is `"medium"` here.

**Which conversations use these defaults.** With the top-level `alwaysStartWithDefaultModel` set to `true`, every new conversation and session begins from the default model and its default effort level.

**What the user sees.** Someone who starts a new task finds Claude Sonnet 5 selected at medium effort. The **Effort** control shows low, medium, and high, whether the user stays on Claude Sonnet 5 or picks Claude Opus 5.